Before a budget discussion, a chief technology officer has to explain which parts of the company might benefit from AI that carries out coding work on its own. He needs a short list of concrete uses.

Four examples appear in Anthropic's guide on scaling agentic coding across an organization. The guide uses the term agentic coding tools for AI systems that act as autonomous coding agents, and it says they can:

1. Modernize legacy codebases.
2. Accelerate onboarding.
3. Automate incident response.
4. Enable non-technical contributors.

These examples involve teams with outdated systems, new engineers, Site Reliability and DevOps teams, and product managers and designers. The officer should present them as examples, because the guide says these use cases "only scratch the surface of what's possible." For more, it points to Anthropic's article on how Anthropic teams use Claude Code.